# The On-Call Kit and one of its test fixtures

The On-Call Kit, published by Anthropic as the GitHub repository `anthropics/oncall-kit`, places Claude in a team's incident channel. Its README describes a loop: when an alert fires, Claude investigates and posts a first-pass diagnosis with a link behind every claim, a human decides what to do, and Claude then watches the fix land and writes down what was learned. A guided setup drafts the team's playbooks from its own incident history, reading past incidents such as alert threads. The kit is a reference implementation that is not maintained and is closed to contributions.

The repository also holds made-up test material. The file `test-fixtures/corpus/threads/INC-2036.md` is a test fixture, meaning invented data for testing, and it marks itself as fictional in its title:

```
# INC-2036 — 2026-05-24 (FICTIONAL — test fixture)
```

Below that title is a six-message thread in which an on-call engineer handles an alert from start to finish. A bot announces that the `deploy-error-rate` alert is firing, and Priya Shah picks it up. She notes how she investigated (error rate by release tag, a comparison of the release with the one before it, canary results in the pipeline), names the root cause as a config-only deploy that flipped a feature flag's default, and records the fix, a config revert that she asks Jordan to perform. Her last message, stamped +21m, says that metrics are back to baseline and that she is resolving the incident. Claude does not appear in this thread; the person on call does the investigating.